# Operator's checklist: before you answer a waiting call

In a Claude Managed Agents session with async tools (beta, header `managed-agents-2026-04-01`), some tool calls wait on you for an answer, such as a decision to allow or deny them. Async tools work alongside permission policies, session budgets, subagents and advisors, workflow runs, defined outcomes, MCP servers, web fetch, scheduled deployments and OpenTelemetry spans. Self-hosted sandboxes are supported once you update your worker, and session webhooks are supported with a caveat. These checks cover the combinations that affect how you answer.

**1. Don't count on a webhook for each call.** A call might get no session webhook, so webhooks alone can miss calls.

**2. See whether the call already has a result.** If the server closes a subagent's waiting call, or you deny it, the primary thread's stream gets a copy of the error result. The copy can show up ahead of the call's event. Never start a call that already has a result.

**3. Don't read a missing copy as proof that the call is open.** When the subagent's thread is archived, its call might get no copy on the primary thread's stream.

**4. At the budget cap, change the budget first.** The server may have paused scripts because the agent has a lot of unread output. At the cap, it ends those scripts once no call on that thread runs or waits on you. To preserve them, raise or remove the budget before any open call on the thread gets a result. For a waiting call, the order is:

1. Raise or remove the session budget.
2. Answer the call.

Answering first can cost you the paused scripts.